**Q: I was under the impression that MCP servers have to be installed and run locally. The one I need is hosted in the cloud, so is it off limits for the Claude Agent SDK?**

No, local processes are only one option. The Claude Agent SDK connects to cloud-hosted MCP servers and remote APIs over HTTP or SSE. You supply the server's `url` and a `type` naming the transport: `"sse"` for an SSE server, `"http"` for the streamable HTTP transport. These TypeScript options use streamable HTTP:

```typescript
options: {
  mcpServers: {
    "claude-code-docs": {
      type: "http",
      url: "https://code.claude.com/docs/mcp"
    }
  },
  allowedTools: ["mcp__claude-code-docs__*"]
}
```

The server's documentation tells you which transport it supports, and that decides between the two `type` values.